Artifact watching in local Claude Code sessions changed in version 2.1.274 (September 17, 2026). A new version of an artifact published elsewhere no longer started a turn, and Claude began learning of it from a later Artifact tool result. Artifact publishing was improved in the same release: a publish built on an older version began to be stopped before it is sent, and the newer page was supplied to merge.